Nobody at a genealogy website ever customized batch limits on the Claude workspace that transcribes old letters overnight, so the workspace's limit listing has no batch row. The team wants to see how many requests can be queued.

Calling the Rate Limits API's `/v1/organizations/workspaces/{workspace_id}/rate_limits` endpoint with `include_inherited=true` and Admin API credentials fills the gap. The `data` list then has an entry for every group that applies to the workspace and has an organization-level value, overridden or not. A model group applies when the workspace can access at least one of its models. An example batch entry includes:

```json
{
  "group": { "type": "batch", "id": "rlg_01Wn3pBz6kCg9vHtQ7mLxD5a" },
  "models": null,
  "limits": [
    {
      "type": "enqueued_batch_requests",
      "value": 500000,
      "org_limit": 500000,
      "source": { "type": "organization" }
    }
  ]
}
```

Code that prints `models` must handle `null` here. The `enqueued_batch_requests` limiter can be read but not set; sending it in an update returns a 400 error.